Repeated runs of one configuration differed by as much as 10 points in Anthropic's chart-reading measurements on Claude Managed Agents. Because tools were enabled and Claude Sonnet 4.6 did the grading, the numbers cannot be set beside the public leaderboard. The Claude Opus 5.5 system card results are also off limits for comparison, so the scores only rank Anthropic's configurations against each other. The 100 questions come from Surge AI's Chartography.